A finance team tracking Claude costs midway through a migration has two streams to watch. Traffic still on the existing Anthropic organization is billed the way it always was. Traffic already shifted to Claude Platform on AWS is billed through AWS Marketplace, and a cap on that spending is set as a spend limit in the Claude Console. Instead of prepaid credits, the AWS-billed usage is charged in Claude Consumption Units.